Forty of a hundred files have been processed, and your code wants the agent to know. The running call can't carry that news, because its one result is all that the call returns. The update travels as a separate message from the client. Its reader is the primary thread, whether the primary thread or a subagent made the call. This is how progress from a custom tool reaches the agent in Claude Managed Agents sessions with async tools (beta).